**The "active" light that only turns on once**

At a stock-photo agency, an agent captions thousands of images in a background job. The code lights an "active" indicator the first time work begins and ignores repeats as duplicates. After the spending cap was lifted, captions flowed again while the light stayed off.

The job is a workflow run in Claude Managed Agents (beta), meaning one execution of a program the agent wrote to run many agents. Its `workflow_run.status_running` event can arrive more than once. The first comes when the run starts its work, which can be a while after `workflow_run.created`. Another comes each time the run resumes after a pause at the session's budget.

The agency should drop the first-time-only check and show the run as running on every `workflow_run.status_running`. One gap remains: a resume after an interrupt might not send the event, so the light can't depend on it in that case.